Getting a fresh webhook token for a GitLab-hosted plugin marketplace takes work in both claude.ai and GitLab. On claude.ai, you remove the webhook and enable it again, which displays a new token and leaves the earlier one unusable. In GitLab, under the project's **Settings > Webhooks**, you delete the previous webhook and add one with the URL and token shown. The claude.ai part starts from **Marketplaces** in **Organization settings**: open the marketplace, select **Configure webhook** beside **Sync automatically**, then **Remove webhook**, then **Configure webhook** once more and **Enable webhook**. GitLab configurations are in public beta.